After a month of testing a board-game rules assistant, its developer notices that every trial conversation is still around and wonders when old ones expire.

In Claude Managed Agents, sessions are stateful resources, and their transcripts persist until you delete them. Clearing out test runs is a step that the developer has to take.

The feature is also not eligible for Zero Data Retention (ZDR). There is one exception: self-hosted Managed Agents under Legacy ZDR. Outside that case, running sandboxes on your own infrastructure doesn't make it eligible.

Managed Agents is in beta on both platforms that offer it, the Claude API and Claude Platform on AWS. Its beta header is `managed-agents-2026-04-01`.